The operations manager of a catering company asks her IT contractor why one connector's sign-in lists permissions by name while another lists none. The contractor needs to know when that line can be skipped.

In Claude Desktop on 3P, the line is `oauth.scope` in a `managedMcpServers` entry, which configures one MCP server. Scopes are the permissions requested at OAuth sign-in, and the value is a single string of space-separated scopes. When it is unset, the scopes that the server advertises are requested. It becomes required in three cases: with Tenant ID (`oauth.tenantId`), with Auto-connect (`oauth.autoConnect`), or with no resource parameter (`oauth.omitResource`). The first connector uses a single-tenant Entra app, so it sets a tenant and must name its scopes:

```json
"oauth": {
  "clientId": "<client-id>",
  "tenantId": "<tenant-id>",
  "scope": "openid api://<app-id>/<scope>"
}
```

The second uses none of the three and can rely on what its server advertises.